**`mcp_server_url` on Managed Agents vault credentials**

`mcp_server_url` is the key for MCP credentials in a Claude Managed Agents vault, the store of secrets that Anthropic manages. Both MCP credential types, `mcp_oauth` and `static_bearer`, use it. When the agent connects to a Model Context Protocol server at that URL, the token is injected automatically. These vault credentials are the only way to authenticate MCP servers. The agent's own declaration carries no auth field:

```json
{
  "mcp_servers": [
    { "type": "url", "name": "linear", "url": "https://mcp.linear.app/mcp" }
  ]
}
```